The manual curl test in the Zoom plugin's Team Chat webhook guide (anthropics/knowledge-work-plugins) sends one hand-made POST request to a chatbot's webhook endpoint, the URL where Zoom delivers events such as slash commands and button clicks. It stores the development server's address in `WEBHOOK_BASE_URL`, using port 4000 and the placeholder `YOUR_DEV_HOST`, then posts the JSON body `{"event":"test"}` to the `/webhook` path.

```bash
WEBHOOK_BASE_URL="http://YOUR_DEV_HOST:4000"

curl -X POST "$WEBHOOK_BASE_URL/webhook" \
  -H "Content-Type: application/json" \
  -d '{"event":"test"}'
```

The guide expects this request to fail signature verification.